**Decision Guide: Does the Adobe Journey Optimizer Plugin Fit the Job?**

The Adobe Journey Optimizer (AJO) plugin appears in the Claude marketplace on claude.com. Three questions help a team compare its needs with what the plugin's listing describes.

**Is the object covered?** The plugin works with AJO journeys, campaigns, offers and channel configurations. For these objects, it lets people inspect, summarize and troubleshoot directly from Claude.

**Is the task among the listed uses?** The listing says that users can do the following:

- check journey and campaign statuses
- surface stopped or orphaned drafts
- spot channel configuration issues
- review their orchestration portfolio

**Do the named tools reach the right subject?** A tool is an operation that the plugin's server, the AJO MCP server, makes available. The listing names seven, grouped here by the subject in each name.

| Subject in the name | Tools |
|---|---|
| Sandboxes | `ajo_list_sandboxes` |
| Campaigns | `ajo_list_campaigns`, `ajo_get_campaign` |
| Journeys | `ajo_list_journeys`, `ajo_get_journey` |
| Channel configurations | `ajo_list_channel_configurations` |
| Loyalty challenges | `ajo_get_loyalty_challenges` |

Campaigns and journeys each have a pair of tools, one named with "list" and one named with "get". Sandboxes and channel configurations each have a single "list" tool, and loyalty challenges have a single "get" tool.

A team that answers yes to all three questions still has the release stage to weigh. The listing notes that the AJO MCP server is in beta, and that server provides all seven tools in the table.